Priya does the books for a family-owned print shop and wants a cash forecast whose totals match the transactions behind them. Her ledger is QuickBooks, and the headline figure on a report is the easiest number to grab.

Anthropic's cash-flow-snapshot skill, in the Small Business plugin, warns against grabbing it: "QuickBooks summary fields lie." Before quoting any total from a QuickBooks summary object, Claude is told to read `shared/quickbooks-report-traps.md`, which the skill references as `../../shared/quickbooks-report-traps.md`.

The skill names two failures. The accounts payable (AP) aging summary can show a negative overdue figure, and the profit and loss (P&L) summary can report expenses as zero against real rows. It gives two fixes: total the rows, or use the detail call. For Priya's forecast, the numbers should come from one of those routes.